`MIGRATION.md`, kept in the `anthropic` Python SDK's own repository, outranks every other guide to the 0.x to 1.x upgrade of the Claude API client. It is the authoritative change list, so it is worth fetching whenever it can be reached. If some other set of upgrade instructions says something different, follow `MIGRATION.md` and note the disagreement when reporting on the upgrade.